On Monday, a platform engineer named Omar stored the identifier of a file in a Claude project. On Wednesday, after a teammate edited and saved that file, his nightly job asked for the same identifier and was told that it wasn't found.

This is expected behavior in the Claude Compliance API for a project whose `is_coordinated` is true. In such a project, the `id` of a `ProjectFile` (the object that describes an attached binary file) starts with `claude_proj_file_`, and each save gives the file a new `id` and a new `created_at`. The old `id` is then not found. Omar's job should call List project attachments, `GET /v1/compliance/apps/projects/{project_id}/attachments`, to obtain the current `id` rather than reuse a stored one. The `id` is opaque in any project, so his code should pass it along as received.